**How fast does Anthropic's directory notice a push to my plugin repo? Can I speed it up?**

By default, the directory looks at your plugin's tracked branch for new commits on a schedule. Two things shorten the wait.

For ongoing speed, set up the GitHub push webhook, which makes the directory also check whenever you push. If you've already submitted, go to the plugin's **Settings** tab in the developer portal and select **Set up** under **Updates**.

For a one-time check, open the plugin from **Submissions** at claude.ai/directory/manage and select **Check for new commits**, which checks right away. A rejected submission is an exception: the directory stops scanning it until you resubmit.